**Legacy thinking configurations: one form crashes, one form overspends**

Legacy thinking configurations are old request settings for Claude's thinking that an app carries into a migration. A measured migration showed two outcomes. A dated budget-tokens shape was rejected outright at the field level by every Claude model current at the time, as probes verified, and it needed re-authoring before any comparison could run. The period-correct form, which runs on all of those models, raised cost without failing. The second outcome is the worse one, since no error draws attention to it.